# ChatAndBuild in three stages: before Claude, with Claude, and next

Anthropic's case study of ChatAndBuild, a no-code app development platform, tells its story in sequence without giving calendar dates or a Claude model version. The stages run as follows.

**Stage 1: before Claude.** AI development was not easily accessible to everyone, in the case study's telling. Coding knowledge was the first gate, since traditional platforms required a great deal of it and so left AI creation to technical specialists. Language was the second, because support for non-English speakers was inconsistent. Ownership was the third: a user who moved to another platform forfeited the AI expertise built up on the old one and owned none of that digital intelligence.

**Stage 2: with Claude.** By the time of the case study, ChatAndBuild's users were building 100+ AI applications a day. The case study credits the platform, working with Claude, with production-quality code generation across 40+ languages.

**Stage 3: work under way.** Two efforts were still in progress. One was the Language-Optimized AI Development Suite, a product in development that would help developers automatically tune their prompts and agent training from language to language, with the goal of getting the most capability per token. The other accompanied growth toward millions of NFAs, an abbreviation the case study does not expand. As it scaled, ChatAndBuild was stretching Claude's capabilities in three directions: persistent learning, cross-agent collaboration and complex reasoning chains.